**I was browsing legal connectors for Claude and came across CoCounsel Legal. How does it describe itself, and what is it supposed to be built on?**

The Claude marketplace listing for the Thomson Reuters CoCounsel Legal connector says that CoCounsel Legal "delivers fiduciary-grade agentic AI, built on the authority of Westlaw and the guidance of Practical Law." Two foundations are named in that sentence. Westlaw is credited with the authority behind the product, and Practical Law is credited with the guidance. The phrase "fiduciary-grade agentic AI" is the listing's own characterization of CoCounsel Legal, so it should be read as a claim made in the product description. The connector that brings CoCounsel Legal into Claude is offered as a pilot.